**Running a self-hosted worker with the `ant` CLI. Do I need to trap signals?**

No. For Claude Managed Agents (beta), the `ant` CLI worker handles both SIGTERM and SIGINT on its own, with nothing for you to configure. On either signal it does three things: it cancels any tool call that is in flight, it posts an error result for that call, and it marks the work item (the queued unit of work the worker claimed for the session) as `stopped`.

The built-in handling belongs to the CLI only. The SDK's `EnvironmentWorker` installs no signal handlers, so SDK workers need their own cancellation code. Even with the CLI, stop the process with SIGTERM and leave it time to finish, since a killed process runs no teardown.